**SSH hosts, Modal, and model endpoints in Claude Science**

SSH hosts, a Modal account, and scientific model endpoints that members connect to the Claude Science desktop app receive work directly, without it passing through Anthropic. That work isn't under the organization's customer-managed encryption key or any Anthropic-managed key, so review how those providers handle data. These connections can be turned off under **Organization settings** > **Claude Science**. The standalone app closed on December 16, 2026 (January 8, 2027 for Enterprise).